The developer of a shared notes app has one rule that must survive every release: one customer can never see another's content. A rule that must always hold is called an invariant, and Anthropic tests for these at its continuous integration (CI) stage. Deputy CISO Jason Clinton described the practice in his July 21, 2026 article "How Anthropic secures its AI-native software development lifecycle." Alongside the agent reviews of pull requests, another round of testing focuses on invariants like "user A can never read user B's data," and it triggers additional manual reviews.

Anthropic does not rely on agents alone for scanning at this stage. It combines its agentic scans with SAST (static application security testing) tools, which post directly on pull requests.